**Q: In pairwise grading for my Claude API eval, the old prompt's output always goes in slot A and the new one's in slot B. Consistent ordering is good practice, right?**

Here it works against you. An LLM judge comparing two responses is exposed to position bias, where the slot influences the verdict, and a fixed order ties that bias to one variant. Either of two remedies works. You can randomise the A/B assignment for each case, as in this Python:

```python
import random

pair = [("old", old_output), ("new", new_output)]
random.shuffle(pair)  # do this per case
(a_name, a_text), (b_name, b_text) = pair
```

Keep the names for mapping the verdict back, and show the judge only the texts. Alternatively, score both orders for every case and average the two results.